The first deployment of a sports-statistics agent runs its tools as root in a stock container, with logs kept forever. The developer assumed that a managed service would bring safe settings along.

With a Claude Managed Agents self-hosted sandbox, Anthropic runs the agent loop, but tool execution happens on your infrastructure, and so this security work is yours:

- **Container hardening:** run non-root, use a read-only root filesystem, and drop capabilities.
- **Egress restriction:** limit the sandbox's outbound traffic, since no default limit exists.
- **Key custody and rotation:** store `ANTHROPIC_ENVIRONMENT_KEY` in a secrets manager and rotate it on exposure.
- **Least privilege:** give the tool process only the access it needs.
- **Logs:** decide their retention and redact them.

If the team would rather not run the container, `config.type: "cloud"` leaves container lifecycle, hardening, and networking to Anthropic.